A pet-boarding chain runs booking agents on Kubernetes, and its upgrade of self-hosted Claude Managed Agents from 0.14.0 to 0.20.0 needs values files that Helm will accept. Three settings tied to the old release matter here.

- **`earlierNames`, in the server values file:** `helm upgrade` requires it for every deployment coming from 0.15.0 or earlier.
- **`egress.mode`, in every sandbox values file:** `helm upgrade` requires it when the old release is 0.14.0 or earlier, which includes this chain.
- **The names of the server's Services, in the sandbox values file:** These are needed when coming from 0.15.0 or earlier with `egress.mode: gateway`. Without them, `helm upgrade` fails.

If the chain picks `gateway`, all three apply. Each copied values file also needs `release: 0.20.0` at the top level, or `helm upgrade` fails for that reason instead.